**`src/lib/analysis.ts` in the Research Desk solutions**

`src/lib/analysis.ts` is the file for TODO 5 in the solutions to The Research Desk, Anthropic's Claude Managed Agents workshop in the anthropics/cwc-workshops repository. It contains the memory-store mount on analyst sessions. The analysts in question are the workshop's filing analysts, one per ticker, and TODO 5 is one of the numbered `TODO(workshop-N)` stubs left for participants to complete.

| TODO | File | Contents |
|---|---|---|
| 5 | `src/lib/analysis.ts` | memory-store mount on analyst sessions |